From Claude Opus 4.5 through Claude Opus 4.6, Claude Opus 4.7, Claude Opus 4.8 and Claude Opus 5, the per-token rates stay constant. In USD per million tokens (MTok), base input is $5 and output is $25. Writing a prompt prefix costs $6.25 / MTok for the 5-minute prompt cache and $10 / MTok for the 1-hour prompt cache. Cache hits and refreshes, the reads of a cached prefix, cost $0.50 / MTok, which is the standard 0.1x of base input.